**New to running Claude Managed Agents on our own server. My agents use memory stores. Which piece handles syncing them, and do I need to prepare anything?**

Your workers do the syncing. A self-hosted Claude Managed Agents server has its own database and workers, and memory store sync is the workers' job, so they need preparation.

The setup is the same one used for memory stores in self-hosted sandboxes. If you've already configured workers for memory stores in self-hosted sandboxes with the hosted service, follow those steps again. Also note that a self-hosted server starts empty and can't import resources from the hosted service, so you create the memory stores again and update their IDs in your client.